Under each answer on a woodworking plans site sits a reference labeled "export_17", linked to a temporary download address, quoting the entire plan from lumber list to final coat.

All three flaws trace to how the site fills its `search_result` blocks, the Messages API format for citable content. A citation repeats the `source` and `title` that you supply, so use a clear, permanent URL and a descriptive title. Its `cited_text` contains whole blocks from the `content` array, so a single large block is returned in full every time. Splitting long content into logical text blocks gives Claude finer citation boundaries:

```json
{
  "type": "search_result",
  "source": "https://example.com/plans/workbench",
  "title": "Workbench Plan",
  "content": [
    { "type": "text", "text": "Materials: maple boards and wood glue." },
    { "type": "text", "text": "Assembly: join the legs before the top." },
    { "type": "text", "text": "Finishing: apply two coats of oil." }
  ],
  "citations": { "enabled": true }
}
```

A citation of the finishing step then has `start_block_index` 2 and `end_block_index` 3.